Does the limit have to be enforced, or does Claude only need a number to aim for? On the Claude API, pacing across an entire agent loop comes from a task budget, which informs Claude of the loop's token allowance but is not a cap. An enforced ceiling exists per request: it counts thinking and text as one total, is separate for every request in a tool loop, and truncates the answer when set too low. That ceiling is `max_tokens`.